**How an em dash can stop a PowerShell script from parsing**

A single em dash or curly quote can make an entire `.ps1` script fail at the parsing stage. According to the CLAUDE.md of anthropics/financial-services, this happens when the file has no byte order mark (BOM) and is decoded using the machine's ANSI code page rather than UTF-8. The resulting garbled text, or mojibake, can include a literal `"` that ends a string. The shell that decodes files this way is Windows PowerShell 5.1, which that document calls still the default on managed Windows.